Tidying an old configuration, Marek, a contractor maintaining a publishing house's automation, deletes a line that had switched his agent's memory tools off. He expects them to come back on, yet they stay off.

The line was `enabled`, under `tools.memory_toolset_20261030.default_config` in the `anthropic_beta_bedrock_agent` resource of the Anthropic Terraform provider, which manages a Managed Agents agent on Amazon Bedrock. This Boolean decides whether the memory tools are enabled and available to Claude by default, and it defaults to true if not specified. However, removing it from the configuration keeps the current value, which explains what Marek saw. Editing or moving the list entry can reset it, though, so the kept value may not last. To get a definite result, Marek writes the value out:

```terraform
tools = [{
  memory_toolset_20261030 = {
    default_config = { enabled = true }
  }
}]
```